Fleet maintenance software for city buses poses three chores for an assistant: boil down a giant mileage export, check each bus's service history in turn, and order an inspection only when a reading crosses a limit.

Each chore matches a case where programmatic tool calling is particularly useful. The feature has Claude call the developer's tools from code in a code execution container.

- **Large data processing:** the mileage export is filtered or aggregated before it reaches Claude's context.
- **Multistep workflows:** service histories are fetched serially or in a loop without sampling Claude between calls, which saves tokens and latency.
- **Conditional logic:** the code decides on an inspection from an intermediate tool result.

It requires code execution version `code_execution_20260120` or later, `allowed_callers: ["code_execution_20260120"]` on each tool involved, and a supported model such as `claude-sonnet-5-5`.